**Is `kill -9` harmless for a worker that syncs memory?**

*Our deploy script hard-kills Claude Managed Agents self-hosted workers and starts fresh ones on the same host. Memory lives with Anthropic, so I assume nothing local matters.*

Local state does matter. The worker keeps a copy of each memory store under `/mnt/memory` and syncs it on an interval, and a killed worker can leave that directory behind. A later mount then fails with the log line `something already exists at the memory store's path`. Removing the directory named in the log clears the error, but any edits in it that hadn't synced are lost. Have the deploy script send a signal that the worker's entrypoint turns into cancellation, so the final upload still runs.